Once a memo, report or technical paper that Claude generated has been through its last round of revisions, the remaining step is getting it to colleagues. A single click handles that in the Claude app's file creation feature: the document can be saved with Download or sent out through the Google Drive export. More generally, finalizing and sharing a file that Claude created comes down to either opening it in Drive or hitting Download.